**How much of a cost code came from projects?**

Knowing that `CC-4410` cost $250 USD doesn't say how much was project work. To isolate it, split each tag value by project and sum only the rows that carry a project ID. Because grouping by `tags.claude_apps` has limits, review them before the request gains a dimension or a new range. In this Usage and Cost Analytics API beta for eligible Claude Enterprise organizations, the dimension to add beside `tags.claude_apps[cost_code]` is `claude_project_id`.